`tags[claude_project][cost_code][]=`, with nothing after the equals sign, filters a Usage and Cost Analytics API report to usage that has no value for the project tag `cost_code`. The SDK and the `ant` CLI express the same filter with an empty string as the value. If the organization hasn't created the key, this empty entry matches all usage, and a value on that key matches nothing. The filter belongs to the beta with the header `analytics-usage-cost-2026-08-24`.